# FAQ: Credentials and Session Options for MCP-Connected Claude Managed Agents in Go

**Where does my GitHub token go when I define the agent?**

It goes nowhere in the agent. Claude Managed Agents (beta) divides the integration with an MCP server, a URL-addressed provider of tools, between two objects. The agent declares the server and says nothing about authentication. The secret is stored in a vault, a container for credentials, and the session attaches that vault.

**How does a session receive the vault?**

List its ID in `VaultIDs` on `anthropic.BetaSessionNewParams`. The same call to `client.Beta.Sessions.New` names the agent and the environment:

```go
session, err := client.Beta.Sessions.New(ctx, anthropic.BetaSessionNewParams{
    Agent: anthropic.BetaSessionNewParamsAgentUnion{
        OfString: anthropic.String(agent.ID),
    },
    EnvironmentID: environment.ID,
    VaultIDs:      []string{vault.ID},
    AsyncTools: anthropic.BetaManagedAgentsSessionAsyncToolsParamsUnion{
        OfEnabled: &anthropic.BetaManagedAgentsSessionAsyncToolsEnabledParams{},
    },
})
if err != nil {
    panic(err)
}
```

**Is a session limited to one vault?**

No. `VaultIDs` is a slice of strings, and a session can attach several vaults that hold credentials for the agent's MCP server URLs.

**Should I create a new agent each time the credentials differ?**

Agents are persistent, so create one during setup, store its ID and keep `client.Beta.Agents.New` out of the request path. Because the credentials arrive with the session, the vault IDs are the part that changes from one session to the next.

**What is `AsyncTools` doing in that call?**

It is the session option that switches on async tools at creation. The field is a union, `anthropic.BetaManagedAgentsSessionAsyncToolsParamsUnion`. Setting its `OfEnabled` variant to an empty `BetaManagedAgentsSessionAsyncToolsEnabledParams` struct enables the feature, and no boolean is involved.